Midway through setting up Anthropic's Small Business plugin, a personal trainer says he has no CRM yet and asks Claude, "which one should I get?"

The onboarding checklist of the `smb-onboard` skill tells Claude never to suggest that an owner switch to a tool the plugin supports. The trainer's question, though, counts as an explicit invitation. In that case the checklist has Claude describe what each connector in the category unlocks, giving each the same number of words and listing them alphabetically. The choice is then left with the owner.

So the trainer receives evenly sized descriptions of the CRM connectors in alphabetical order and decides for himself. Had he named a CRM the plugin lacks a connector for, Claude would not have proposed moving to a supported one.